Ninety gyms use Rafael's membership software, each at its own web address with its own sign-in server, and none of those servers lets applications register themselves. He wants gym managers to connect his remote MCP server to Claude.

When a connector's URL varies per customer and Dynamic Client Registration (DCR) isn't available, the recommended path is a Client ID Metadata Document (CIMD), which Claude uses to identify itself without a registration call. Every customer's authorization server has to advertise both CIMD values:

```json
{
  "client_id_metadata_document_supported": true,
  "token_endpoint_auth_methods_supported": ["none"]
}
```

The check applies to each customer separately. If one gym's server leaves out either value, Claude normally falls back to DCR for that gym. DCR needs a `registration_endpoint`, which Rafael's servers don't have, so he rolls the metadata change out to all ninety.